`slack_route_sig`, the route signature that Anthropic's Slack × Claude Managed Agents bridge keeps in session metadata, is single-use. A signed session is still one that anyone with workspace credentials can send another message to, and its next idle would post their text into the channel. So once the bridge has delivered, or decided it never will, it deletes the signature from the metadata, and later idles are refused. A retryable failure leaves the signature in place so that the retry can still verify.